`read:rbac_groups` and `write:rbac_groups` are the Enterprise Admin API key scopes that govern the group endpoints of a Claude Enterprise (claude.ai) organization, found under `/v1/organizations/rbac_groups`. Group `GET` endpoints need `read:rbac_groups`. Group `POST` and `DELETE` endpoints, which create, rename and delete groups, need `write:rbac_groups`.